The text editor tool of the Claude API divides the work between two parties. Claude decides which command to send, choosing among `view`, `str_replace`, `create` and `insert`, and the developer's code carries that command out. This arrangement is what "client-side" means: the tool runs in the developer's own environment. Claude never reads from or writes to the file system itself, so a requested edit reaches a file only when the application performs it.